The `message` of an MCP elicitation request is the text that a remote MCP server sends with its request when it asks the person for input during a tool call. In a Claude chat conversation on specification version 2026-07-28, Claude displays `message` as a single paragraph of plain text. The server should keep it to 4,000 characters, because Claude can cut whatever comes after that length.